The `attachments` key on a `results.jsonl` row declares a case's input artifacts in the claude-api skill's eval hill-climbing workflow, which improves a Claude app over repeated eval rounds. The file `results.jsonl` holds one line per case per rep (repeat run), and `attachments` is an optional list on that line. Each entry has a `kind`, a `ref` path relative to the flow root and an optional `alt` text:

```json
"attachments": [{"kind":"pdf","ref":"baseline/inputs/case_3.pdf","alt":"source doc"}]
```

The full report viewer renders these input artifacts above the first user turn of the transcript.